Query 5 in the Corp Dev reference of the S&P Global tear-sheet skill covers valuation and peers, and it branches on user input. If the user has supplied specific comparable companies ("comps"), Claude queries those. Otherwise the skill tells Claude to use the competitors tool to identify 3-5 public peers. For each peer it then pulls EV/Revenue (NTM), EV/EBITDA (NTM), revenue growth % and EBITDA margin %, where EV is enterprise value and NTM means next twelve months.